**My MCP server's protected-resource metadata still lists our public auth hostname. That's fine to leave alone when OAuth runs through a Claude Platform MCP tunnel, right?**

No, it needs updating. When the backend OAuth calls go through the tunnel, the MCP server's `/.well-known/oauth-protected-resource` response should reference the tunnel hostname as its authorization server:

```json
{
  "resource": "https://mcp.<tunnel-domain>",
  "authorization_servers": ["https://auth.<tunnel-domain>"]
}
```

The `resource` value is `https://mcp.<tunnel-domain>`, and the `authorization_servers` entry equals the `issuer` in your authorization server's discovery metadata. Your public hostname belongs in that other document, `/.well-known/oauth-authorization-server`, as the host of `authorization_endpoint`. MCP tunnels on Claude Platform are in research preview.